Kofi supports a nonprofit's fundraising team and has been pasting rows of donation totals straight into his prompt. He would prefer that the assistant open the spreadsheet export as an ordinary file and run scripts on it.

Claude Managed Agents, Anthropic's hosted agent runtime, does this in two steps. He uploads the dataset through the Files API, a separate feature in beta, and then mounts it through the `resources` of a session, the running agent instance. The `mount_path` is an absolute path inside the container. In Python, with `env` and `agent` already created:

```python
with open("donations.csv", "rb") as f:
    dataset = client.beta.files.upload(file=("donations.csv", f, "text/csv"))

session = client.beta.sessions.create(
    environment_id=env.id,
    agent={"type": "agent", "id": agent.id, "version": agent.version},
    resources=[{"type": "file", "file_id": dataset.id,
                "mount_path": "/mnt/session/uploads/donations.csv"}],
    title="Donation analysis",
)
```

His task message can then name `/mnt/session/uploads/donations.csv` instead of carrying the rows.